A developer at a five-person design studio runs one AI agent that drafts project estimates. He realizes that if it were tampered with tomorrow, nobody would know how to put last week's version back.

The starting point in Anthropic's "Zero Trust for AI agents" guide is documented rollback procedures. This is the recovery capability at the Foundation tier, the guide's minimum viable security for smaller deployments or initial implementations. A rollback is a return to a previous version of the agent.

The guide lists three things to do. Document the steps to restore previous agent versions. Test the rollback procedures periodically. Maintain previous versions so that restoration is rapid.

Writing the steps down is not enough, because the guide warns that "untested procedures fail when you need them most." The developer should therefore rehearse the restoration periodically, before an incident calls for it.